**I'm building an ordinary video call window with the Zoom Video SDK on Windows, and I was planning to let the SDK do the drawing. Is that the recommended choice?**

It is. The Windows Video SDK guide in the partner-built Zoom plugin, in Anthropic's knowledge-work-plugins repository, recommends the Canvas API for standard video display. With that API the SDK renders directly to your window. The other path, the Raw Data Pipe, passes YUV420 frames to your code, and the guide says to use it only when you need frame-level access for AI, effects or custom recording.